When two HubSpot CRM records need a plain, unlabeled link, nothing has to be sent in the request body: adding `default` to the path of a `PUT` applies the default association type. To sever the pair, a `DELETE` on the path without `default` removes every association between those two records. According to the API reference in the `hubspot` plugin of Anthropic's `claude-tag-plugins` repository, these are v4 associations endpoints.

```
# link with the default (unlabeled) type, no body
PUT /crm/v4/objects/{from}/{fromId}/associations/default/{to}/{toId}

# remove all associations between the two records
DELETE /crm/v4/objects/{from}/{fromId}/associations/{to}/{toId}
```